**Decision Guide: Should This Task Become a Claude Skill?**

A skill is a set of custom instructions for Claude, kept in a SKILL.md file. Anthropic's November 19, 2025 guide to creating Skills offers several checks that help an author decide whether to build one.

**Is the task repeated?** The guide advises against writing skills speculatively. Its test has two questions: "Have I done this task at least five times? Will I do it at least ten more times?" A skill makes sense when the answer is yes.

**Does the task fit what skills do well?** According to the guide, skills are powerful because they encode institutional knowledge, standardize outputs, and handle complex multi-step workflows that would otherwise need repeated explanation or a custom-built agent.

**Can the problem be stated concretely?** Before writing anything, the author should identify the specific task, the triggers that should activate the skill, what success looks like, and the edge cases or limitations. The guide ranks "Extract financial data from PDFs and format as CSV" above "Help with my finance stuff" because the first names an input format, an operation and an expected output.

**Can good output be described?** Success criteria belong inside the skill's instructions so that Claude can self-check. For financial reports, the guide lists required sections, formatting standards, validation checks and quality thresholds.

An author who decides to proceed can write the file by hand or use Anthropic's skill creator template. The guide recommends starting from the template and then tailoring the result.